"Are customers spending more time in our video consultations than last month, and by how much?" asks the product lead at an interior design service built on the Zoom Video SDK. She wants a single percentage.

The usage dashboard example, `getUsageDashboard()`, in the Zoom plugin's Minutes Calculation for Billing guide computes it from participant-minutes, the sum of every participant's session duration. It takes the current month's total minus the previous month's, divides by the previous month's, and multiplies by 100:

```javascript
monthOverMonthChange: (
  (usage.totalParticipantMinutes - previousUsage.totalParticipantMinutes) /
  previousUsage.totalParticipantMinutes * 100
).toFixed(1) + '%'
```

Here `usage` holds the current month and `previousUsage` the month before, both from `calculateMonthlyUsage()`. The `.toFixed(1) + '%'` step produces a string with one decimal place and a percent sign. The value appears in the dashboard's `previousMonth` part, next to that month's period and total.